Omar owns his company's API design standard. Last month he changed the pagination rule in the official document, yet code written with Claude Code still uses the old style. He also heard that an engineer had reworded the instructions Claude follows, and nobody asked him about it.

Those instructions are a skill, a folder whose `SKILL.md` file tells Claude when to apply the standard and what it says. The working practice has two halves. When the policy changes, the skill that encodes it gets changed too, and the policy owner signs off on that change. Omar, as owner, reviews skill changes like code, so both the pagination update and the engineer's rewording come to him for review.

To find out whether the skill was used at all in a given piece of work, he can check the session traces, where skill invocations are logged.